**Q: Three federation resource types in the Anthropic Terraform provider. Which destroys are permanent?**

Two of them. Running `terraform destroy` on an `anthropic_federation_issuer` archives the issuer permanently, and on an `anthropic_federation_rule` it archives the rule permanently.

The third, `anthropic_federation_rule_workspace`, is narrower. Destroying it disables the rule in that one workspace and does not archive the rule itself. There is an exception to remember: when the rule has `applies_to_all_workspaces` set to `true`, it stays enabled in that workspace after the destroy, so removing the resource won't switch such a rule off there.

All of this assumes deletion protection isn't blocking the run. Some resources have it on by default, and while it's on, `terraform destroy` ends in an error.